**Q: I'm new to Zoom's Windows Meeting SDK. I start raw recording, wait, subscribe, and still nothing comes through. What else could be wrong?**

Beyond start order and timing, the Zoom plugin's raw video capture guide in Anthropic's knowledge-work-plugins repository has five more checks for receiving no frames:

- The user ID is valid, meaning that it is not 0 and exists in the participant list.
- That user has their video turned on.
- The subscription uses the correct data type, `RAW_DATA_TYPE_VIDEO`.
- The renderer delegate, the object whose callback receives frames, implements `onRawDataFrameReceived()` correctly.
- You, as the SDK user, have the required permissions: you are host or co-host, or you were granted permission.